Live translation in the Claude mobile apps starts from an ordinary chat. The user opens Claude on a phone, begins a chat, and asks for translation with a request such as "Help me talk with someone who speaks French." A card appears with two languages, and tapping either one changes it. After telling the other person that AI is translating and that the conversation will be saved as text, the user places the phone between them and taps "Start." The feature is in beta on Pro, Max, and Ultra plans, in Claude for iOS (iPhone only) and Claude for Android.